Eager to move fast, a developer at a parking garage operator drafts a new agent that points at the gate-status tools, and the draft won't save. The login server's administrator finished configuring her side that morning, so the developer suspects a missing account.

The order of work can explain it. In self-hosted Claude Managed Agents with Keycloak accepting workload authorization grants (the grants that the deployment signs), each agent and subagent has its own Keycloak user. The administrator first adds users for the agents that already exist, using IDs and scopes from the deployment's operator. Users for new agents come after the operator has set up their server. Until that point, the deployment can refuse to save an agent that names the MCP server. Once the operator is done, the administrator repeats the agent steps for the new agent: add a user, assign its roles, and link it.